**See, create, edit, and delete your Anthropic-managed Claude Platform resources** is a checkbox Google may show on the consent screen that can appear when you open the Claude Console for Claude Models on Google Cloud (Anthropic managed). On that screen, pick the Google account you use in the Google Cloud console. If the checkbox is there, select it and then click **Continue**. Leaving it unselected means the Claude Console can't connect, and it asks you to try again.